A support team lead wants to read the exact opening words her triage agent receives whenever a session starts, so she can compare them with the team's written playbook. A colleague manages the setup in Terraform.

Her colleague uses the `anthropic_beta_deployment` data source from the Anthropic Terraform provider. A deployment is a configured instance of an agent, and `initial_events` lists the events sent to each session immediately after creation. A user message's `content` is a list of blocks. A text block, `initial_events.user_message.content.text`, has only one attribute: a read-only String also named `text`, which holds the text content. The name therefore appears twice at the end of the path. When the first event is a user message that starts with a text block, this prints the wording:

```hcl
data "anthropic_beta_deployment" "triage" {
  deployment_id = var.deployment_id
}

output "opening_words" {
  value = data.anthropic_beta_deployment.triage.initial_events[0].user_message.content[0].text.text
}
```